**Q: My Windows username has a space in it. What happens to the Maven variable that srt hands back?**

In the Anthropic Sandbox Runtime's Windows alpha, `windowsProfileReadEnv` returns variables that point sandboxed tools at your own config. For Maven 3.9+ it is `MAVEN_ARGS`:

```
-s <settings.xml> -Dsettings.security=<settings-security.xml>
```

The value has no quotes, since `mvn` expands the variable unquoted. A path holding whitespace, or a character that the launchers treat specially, is therefore given by its 8.3 names. Where no such name is free of those characters, the variable is withheld, and `srt-win profile status` says why under `env_withheld`. Older Maven needs `-s` on the command line.